**I'm writing error handling for our Claude plugin deploy tool. What specific errors can the version upload endpoint return?**

Create Plugin Version (`POST /v1/organizations/plugins/{plugin_id}/versions`, in the Plugins API for Claude Enterprise organizations) has six specific codes, found at `error.details.error_code` in the response body:

| HTTP status | Code |
|---|---|
| 400 | `cmek_key_disabled` |
| 400 | `cmek_key_network_blocked` |
| 400 | `unsupported_charset` |
| 403 | `sandbox_egress_restricted` |
| 409 | `skill_name_taken` |
| 503 | `registration_pending` |

Three codes share status 400, so branch on the code as well as the status. `registration_pending` means the version was stored but isn't usable yet. The endpoint can also return the Claude API's general HTTP errors, so keep a fallback branch.